Verification access is what an organization grants Anthropic while setting up a linked cloud account on Claude Platform, which is an AWS account, Google Cloud project, or Azure subscription that it proves it administers. Granting it gives Anthropic read access, and that read access differs by cloud. The organization can remove the access later.